# Handover memo: maintaining the review prompt for our Claude Sonnet 5 pipeline

You are inheriting the prompt that tells Claude Sonnet 5 how to review code. These notes explain why it reads the way it does.

You will be tempted to add "only report high-severity issues," "be conservative" or "don't nitpick" whenever someone complains about noise. Claude Sonnet 5 might obey such lines more faithfully than earlier models, finding a bug and then withholding it as below the bar. Recall, the share of real bugs that get reported, can drop as a result. If you ever inherit a harness tuned for an earlier model and see that drop, suspect the harness first, since a capability regression is the less likely explanation.

Our pipeline deduplicates and ranks findings after the model produces them. Any harness with a separate verification, deduplication or ranking stage should tell the model explicitly that the finding stage is for coverage and not for filtering, and ours does. The prompt spells out the trade-off in this sentence from Anthropic's recommended wording:

```text
Your goal here is coverage: it is better to surface a finding that later gets filtered out than to silently drop a real bug.
```

Keeping confidence filtering out of the finding step often helps. The report-everything prompt is also usable where no second step exists, so removing our ranking stage would not force you to rewrite it.

Should you decide that Claude Sonnet 5 must filter for itself in a single pass, avoid qualitative words such as "important" and define the threshold concretely:

```text
report any bugs that could cause incorrect behavior, a test failure, or a misleading result; only omit nits like pure style or naming preferences.
```